**What outbound network options does a Managed Agents sandbox have?**

Two, chosen as the network policy on the Claude Managed Agents environment (the template that session containers are created from).

- `unrestricted` gives the container full egress, with one exception: a general safety blocklist still applies.
- `limited` denies traffic by default. You open things up explicitly with `allowed_hosts` (specific hostnames), `allow_package_managers` (registries such as PyPI and npm) and `allow_mcp_servers` (the MCP server endpoints configured on the agent).

Pick `limited` when you know which destinations the job needs and want everything else shut. Note that `unrestricted` does not literally mean every host on the internet, because of the blocklist.